**From a 1325x233 crop to a 2576x453 image: a zoom example for Claude**

A strip of 1325x233 px came back enlarged to 2576x453 px in the manual test of the Claude Cookbook zoom-tool notebook (Python). The strip was the upper 30% of a chart measuring 1325x777, and no pre-resize was needed, so the copy for Claude matched the original. The text block in the result read:

```
Zoomed into (0,0)-(1325,233) of the image you see at 1325x777px: a 1325x233px region of the original, returned magnified to 2576x453px.
```

The crop-and-magnify function that produced this output is the notebook's `handle_zoom()`.